**Blocking and warning from a Python Agent SDK hook**

A hook callback that wants to block returns the top-level key `decision` with the value `"block"`; no other value is permitted there. The explanation for the block goes in `reason`, while a warning intended for the user goes in `systemMessage`. Any of the three can be omitted. The Claude Agent SDK for Python calls them decision fields and defines them on `SyncHookJSONOutput`.

```python
async def block(input_data, tool_use_id, context):
    return {
        "decision": "block",
        "reason": "Validation did not pass",
        "systemMessage": "A hook blocked this step",
    }
```